`INormalVideoRenderElement` is the video element for a specific participant in the Zoom Meeting SDK for Windows. An app creates it on a video container with the type `VideoRenderElement_NORMAL` and casts the result. The Custom UI example in the Zoom plugin from Anthropic's knowledge-work-plugins repository subscribes it to a user ID, sets 360p resolution, shows it and positions it in a gallery strip.

```cpp
IVideoRenderElement* pNormElement = nullptr;
err = pVideoContainer->CreateVideoElement(&pNormElement, VideoRenderElement_NORMAL);

INormalVideoRenderElement* pNormal =
    dynamic_cast<INormalVideoRenderElement*>(pNormElement);

pNormal->Subscribe(userId);
pNormal->SetResolution(VideoRenderResolution_360p);
pNormal->Show();
pNormal->SetPos(r);
```